# How to set the date range for a Claude API token usage report

`GET /v1/organizations/analytics/usage` is the Claude API's beta endpoint for token usage by dimension. It needs an Admin API key or a key with the `read:analytics` scope, and it is unavailable to organizations with HIPAA readiness enabled.

**Step 1: choose the start.** `starting_at` is required and inclusive. Write it as an RFC 3339 timestamp with a timezone. It cannot precede 2026-01-01T00:00:00Z, and on the first page it must fall on a UTC day no more than 456 days before the current UTC day.

**Step 2: choose the end.** `ending_at` is exclusive, and the range may span 31 days at most. Without `time_bucket_width` you can omit it, and it defaults to now or `starting_at` + 31 days, whichever is earlier. Once `time_bucket_width` is set, it is required. With `claude_project_id` or a tag in `group_by[]`, the limit can be shorter and `ending_at` can be required.

**Step 3: mind the last second.** A value of either parameter that lands in the final second of a minute, such as 23:59:59, counts as the start of the following minute.

**Step 4: choose the rows.** This request covers March 2026, which is exactly 31 days, and is valid while March 1 lies within the 456-day window:

```
GET /v1/organizations/analytics/usage
  ?starting_at=2026-03-01T00:00:00Z
  &ending_at=2026-04-01T00:00:00Z
```

It sends no `group_by[]` and no `time_bucket_width`, so a single row aggregates the month. Adding `group_by[]=model` returns a row for each model with usage, and adding `time_bucket_width` repeats those rows per time bucket that has usage. All combinations arrive across pages, ranked by the `order_by` metric or ordered by bucket.